**Q: I had the impression that Claude's Analytics APIs are purely a Claude Enterprise thing, for seeing what people do in claude.ai. Is Claude Code reporting somewhere else entirely?**

That impression covers half of it. The Analytics APIs report on two subjects: Claude Code use is one, and how people use Claude in Claude Enterprise is the other. A script that reports on Claude Code therefore belongs with the Analytics APIs, as does a script that reports on a Claude Enterprise organization's use of Claude.

As with the other APIs for administering Claude, the program needs a credential first, and Admin API keys and tokens fill that role. Token usage and cost are a separate job, handled by the Usage and Cost Analytics API.